A support engineer keeps a folder of hand-written HTTP requests that she edits whenever she wants to test a prompt, upload a file or check on an agent. She wants a single terminal tool in place of those snippets.

`ant`, the official command-line interface (CLI) for the Claude Platform, does that job. It brings the Claude API into the terminal, where she can send messages, manage agents and sessions, upload files, and write scripts against every API endpoint.

After installing it, she logs in with her Claude Console account and sends a message:

```sh
brew install anthropics/tap/ant
ant auth login
ant messages create \
  --max-tokens 1024 \
  --message '{role: user, content: "Hello, Claude"}' \
  --model claude-opus-5-6
```

Full documentation is at platform.claude.com/docs/en/api/sdks/cli.